**Timeline: sessions and safeguards in Claude in Chrome**

Claude in Chrome is Anthropic's extension that lets Claude act in the browser. The sequence below follows Anthropic's account from August 12, 2026.

**After the pilot.** Anthropic added a check on Claude's own actions. The check is separate, and it reviews a consequential action against the user's original request. According to Anthropic, the result is fewer interruptions with oversight maintained.

**Until August 12, 2026.** The side panel kept its own sessions, apart from those in the Claude apps. Context and conversations did not pass from one to the other.

**August 12, 2026.** Anthropic announced that the side panel now runs a Claude Cowork session, the one already used on desktop, web, and mobile for longer, multi-step work.

**The risk as stated on that date.** Anthropic said that Claude in Chrome shares the risks of any AI agent acting in a browser, with prompt injection foremost. Prompt injection means that malicious actors plant instructions in web content, for example a web page, an email, or a document. Such instructions may be invisible to the user and can still steer Claude into actions that the user never intended.

**What continued.** Claude in Chrome still asks the user before certain irreversible or costly actions, with making a purchase and sharing personal data as the named examples. Anthropic's position was that this confirmation and the action check meaningfully reduce the risk, and that they cannot eliminate it.